**What gets appended to `messages` on each pass of a Python computer use loop?**

*I keep muddling the order.*

Claude's response goes in first as an `assistant` message, then all tool results as one `user` message. Here is a simplified loop for the Python SDK. `client` is `anthropic.Anthropic()`, `TOOLS` declares only `computer_toolset_20260801`, and `process_tool_calls` is a helper that runs the requested computer actions in order and collects their results:

```python
def sampling_loop(model: str, messages: list[MessageParam], max_iterations: int = 10):
    for _ in range(max_iterations):
        response = client.messages.create(
            model=model,
            max_tokens=4096,
            messages=messages,
            tools=TOOLS,
        )
        messages.append({"role": "assistant", "content": response.content})

        tool_results = process_tool_calls(response)
        if not tool_results:
            return messages  # No more tool use; task complete

        messages.append({"role": "user", "content": tool_results})

    return messages
```

An empty `tool_results` means the task is complete, so the function returns `messages` with no user turn added. Otherwise the cycle repeats, up to `max_iterations` times.